**Newer pricing keys for Claude Code and its gateway**

Lena handles cost tracking for an engineering department. She maintains custom price entries for Claude Code and for the company's Claude apps gateway, and she keeps a side spreadsheet for cache writes and long prompts on Haiku 5.5. She worries that updating the entries will break what she already has.

Claude Code 2.1.334 (December 1, 2026) added keys in both places where pricing is configured:

- In `modelPricing`: `cacheWrite5m`, `cacheWrite1h` and, for Haiku 5.5, `longPrompt`.
- In the gateway's `pricing.overrides`: `cache_write_5m`, `cache_write_1h` and `long_prompt`.

The spelling differs by location: `modelPricing` uses camelCase names, and the gateway uses names with underscores. The old keys still work, so Lena's existing entries remain valid and she can adopt the new keys when she is ready.